A volunteer who maintains the scheduling site for a community choir notices that members see raw JSON whenever a Zoom call fails behind the scenes. She wants them to read a plain sentence instead, even for failures she has never seen.

The partner-built Zoom plugin for Claude, in the GitHub repository anthropics/knowledge-work-plugins, recommends user-friendly error messages in the common-errors reference of its rest-api skill. Its JavaScript example looks up `error.code`, the numeric code in Zoom's error response, in an object named `errorMap`. Any code missing from the map gets a generic fallback, so the member always receives readable text.

```javascript
function getUserFriendlyError(error) {
  const errorMap = {
    1001: 'User not found. Please check the email address.',
    300: 'Invalid request. Please check your input.',
    201: 'Your session has expired. Please sign in again.',
    4700: 'Permission denied. Please contact your administrator.',
    200: 'Too many requests. Please try again in a few moments.'
  };
  
  return errorMap[error.code] || 'An unexpected error occurred. Please try again.';
}
```